**Q: I want to see how busy each wallet is and which assets it moves. How does the Tres Finance ERP rule skill work that out, and will I get wallet names straight from the counts?**

A: Not directly. In the TRES Finance plugin's tres-erp-rule-suggestions skill for Claude Code, per-wallet transaction counts come from grouping `subTransaction` by `belongsTo` with `aggregationLimit: 500`. That yields IDs, so Claude is told to cross-reference them with the wallet data to get identifiers and names. The wallet-by-asset-class cross-tab adds a second grouping field and uses a limit of 1000:

```graphql
query {
  subTransaction(
    groupBy: ["belongsTo", "asset.assetClass.name"]
    aggregations: [{field: id, function: COUNT, alias: "count"}]
    aggregationLimit: 1000
  ) {
    groupedAggregations { groupKey results { alias value } }
    aggregationPageInfo { hasNextPage totalCount }
  }
}
```